**Help desk ticket: "My plugin edit isn't reaching my teammates"**

**Tomás (member, Claude Enterprise organization):** I saved a new version of my personal plugin in claude.ai this morning. The colleagues I share it with still get the old one. Can IT push it live?

**IT administrator:** Your plugin has `owner.type` set to `user`, so the Plugins API lets us read its details and download its files, and delete it if your marketplace's source is `manual` (uploaded rather than synchronized from Git). Choosing the served version or uploading a version returns `403`. Only you can pick the served version or change the shares, and you do both in claude.ai.

Content scanning is on here, and a version saved in claude.ai or stored by a Git synchronization can wait for its scan. It gets stored while the served version stays put, so `latest_version_id` and `served_version_id` differ, as they do on your plugin. Unpinned organization-owned plugins behave likewise: such a version might wait, and otherwise it is served at once. A version saved in claude.ai can wait on a pinned plugin too.

**Tomás:** Did the scan pass?

**IT administrator:** The plugin's own `content_scan` says nothing about a waiting version, and its `updated_at` may not have moved. I read the version instead, which is normally the newest one:

```
GET /v1/organizations/plugins/{plugin_id}/versions/{version}
```

Its scan has not completed. While scanning is on, it is served only once its `content_scan` shows `completed` with `pass` or `warn`, and then it normally goes live without anyone choosing it.

**Tomás:** Can you watch until the two IDs match?

**IT administrator:** We won't poll for that. If the scan fails, or an upload cancels the wait, this version might never be served.